A low-privilege container or virtual machine set aside for the job, no login details within the model's reach, and outbound access limited to allowlisted domains: this setup guards against system attacks and accidents, stolen information and malicious content, in that order. It is worth considering whenever Claude has mouse and keyboard control, because such control brings unique risks that are heightened on the internet. The measures are recommended for the computer use tool on Claude Platform.